After a utility company reports that it has run the Terraform commands for its bucket, the engineer behind an outage-notice writer looks for a special "customer" endpoint to finish the job in code.

The Admin API steps don't call for a different procedure. For Enterprise Frontier Safeguards (EFS) on Claude Platform, a vendor activates a customer's bucket as it would activate its own. The calls are those of customer-owned storage, sent with the storage credential rather than the onboarding one.

Two conditions govern the timing. Activation comes after the customer confirms that they ran the setup. On Google Cloud Storage, which the utility uses, the engineer then waits 10 minutes for the grants to take effect before activating. For a customer on Amazon S3, the steps go from the customer's confirmation to activation with no such wait.